One project in Claude Academy's "Claude on Google Cloud" course, the one belonging to its Model Context Protocol (MCP) section, makes direct calls to the Claude API. A Google Cloud account with Agent Platform access is therefore not the only credential a learner has to bring. Alongside that account, the course asks each learner to have a Claude API key.